Asked how long a refactoring task it has been handed will take, Claude Opus 5.6 usually estimates as though it were the one doing the refactoring, and the figure is rough. In some replies it might also bring up how fast it writes, or repeat text that the developer never put in the prompt. Both behaviors trace to the writing-speed note, a short addition that the API makes to the system prompt.